The network administrator at a furniture manufacturer, Tobias, gets a request from the sales team. They want Claude to read order status from a server that sits behind the company firewall.

The link they need is a custom connector, which connects Claude to a remote MCP (Model Context Protocol) server. Claude makes this connection from Anthropic's cloud infrastructure, so a firewall that blocks outside traffic blocks Claude too. Tobias can fix this by allowlisting Anthropic's IP addresses in the firewall, which lets inbound connections from Claude reach the server. He should take the current ranges from the Anthropic IP addresses page. The server must also be reachable on the standard HTTPS port, 443. If the company is on an Enterprise plan, an MCP tunnel is an alternative, except for HIPAA-ready organizations.